Usha Usman leads operations at a travel agency and has three questions about each agent her developers deployed. Can it ask another model for advice? Can it start helpers? Can it kick off a longer planned job?

For Claude Managed Agents, the Anthropic Terraform provider's `anthropic_beta_agents` data source answers all three under `items.multiagent.multiagent_20261001`, which has three read-only attributes. `advisor` says whether the session's primary thread can consult an advisor model. `subagents` says whether the agent can spawn session threads. `workflows` says whether the agent can start workflow runs.

Her developers can print the block for every agent that has multiagent orchestration configuration:

```hcl
data "anthropic_beta_agents" "all" {}

output "capabilities" {
  value = [for a in data.anthropic_beta_agents.all.items :
    a.multiagent.multiagent_20261001 if a.multiagent != null]
}
```

`multiagent` is null for single-threaded agents, so the filter leaves those out.